**Adding an auto mode rule without losing the built-in ones**

A team wants Claude Code's auto mode classifier to hold back `terraform apply` unless the user explicitly asks for it, while every built-in `soft_deny` rule stays active. These user or managed settings do that:

```json
{
  "autoMode": {
    "soft_deny": ["$defaults", "Never run terraform apply"]
  }
}
```

The prose entry is the new rule. The other entry matters just as much, because an array without it can displace the classifier's built-in rules. Each `autoMode` array that gets set therefore needs the literal string `"$defaults"`.